**Deployment names as model ids: commerce-agents on Microsoft Foundry**

On Microsoft Foundry, a commerce-agents agent running through the Claude Agent SDK refers to models by deployment name. To fix which deployments the Claude Code CLI calls for Sonnet and for Opus, a deployment can set `ANTHROPIC_DEFAULT_SONNET_MODEL` and `ANTHROPIC_DEFAULT_OPUS_MODEL`, both optional. Sign-in works through Entra ID on the Azure default chain or through `ANTHROPIC_FOUNDRY_API_KEY`. Anthropic's guide requires one of `ANTHROPIC_FOUNDRY_BASE_URL` and `ANTHROPIC_FOUNDRY_RESOURCE`, along with the switch `CLAUDE_CODE_USE_FOUNDRY=1`.

```python
from merchant_agent_sdk import make_options

options, toolset = make_options()
options.env.update({
    "CLAUDE_CODE_USE_FOUNDRY": "1",
    "ANTHROPIC_FOUNDRY_RESOURCE": "your-resource",
    "ANTHROPIC_DEFAULT_SONNET_MODEL": "your-sonnet-deployment",
    "ANTHROPIC_DEFAULT_OPUS_MODEL": "your-opus-deployment",
})
```